"A ledger, not a landing page" is the design motto for pages that a small business owner uses behind the scenes, such as a reorder list, a call sheet or a cash snapshot. Decoration is not the goal for these pages, so hero banners, marketing gradients and oversized mission statements are left out in favor of polish and legibility. The motto comes from `artifact-style.md`, the shared style guide of Anthropic's small-business plugin.